**Q: I ran `/claude-api latency-optimize` expecting it to just speed things up, and it asked me about restrictions. What does it want to know?**

The `/claude-api latency-optimize` workflow shapes latency work on a Claude application around four restrictions:

1. Whether cost per task can go up.
2. How much quality can drop.
3. Which latency metric matters most: time to last token or time to first output.
4. Which requests to optimize: typical (p50), slow (p90) or slowest (p99).

It asks these once, as multiple choice, after the findings in its first reply. Any question that your request already answers, or that your code settles beyond doubt, is left out. You can use the free-text answer to state a numeric target or to name anything that is off limits.